Ingrid, a QA engineer, reruns a tutorial notebook many times a day and worries that each run will regenerate the sample staff data and change her results.

The Python setup in the Claude Cookbook guide "Text to SQL with Claude" (published September 23, 2024) builds its SQLite test database only when the file is missing. In outline:

```python
import os
import sqlite3

DATABASE_PATH = "data/data.db"

if not os.path.exists(DATABASE_PATH):
    with sqlite3.connect(DATABASE_PATH) as conn:
        cursor = conn.cursor()
        # cursor.executescript(...) creates the tables
        # cursor.executemany(...) inserts the rows
else:
    print("Database already exists. Skipping creation and population.")
```

On a first run, `cursor.executescript` runs the `CREATE TABLE IF NOT EXISTS` statements, and `cursor.executemany` inserts 10 fixed departments and 200 randomly generated employees. Once `data/data.db` exists, creation and population are skipped, so Ingrid's reruns keep the same rows.